**Q: Which fields show up per article in the source information printed by the Claude and MongoDB RAG cookbook?**

Six fields appear: Title, Company Name, Company URL, Date Published, Article URL and Description. In the Claude Cookbook's Python tutorial "How to build a RAG system using Claude and MongoDB" (March 6, 2024), the `handle_user_query` function formats each document returned by the vector search and ends it with a newline, so every article gets its own line:

```python
for result in get_knowledge:
    search_result += (
        f"Title: {result.get('title', 'N/A')}, "
        f"Company Name: {result.get('companyName', 'N/A')}, "
        f"Company URL: {result.get('companyUrl', 'N/A')}, "
        f"Date Published: {result.get('published_at', 'N/A')}, "
        f"Article URL: {result.get('url', 'N/A')}, "
        f"Description: {result.get('description', 'N/A')}, \n"
    )
```

`get_knowledge` holds the list of matching documents, and a missing field prints as `N/A`.